A developer maintains a bot that operates a desktop accounting program through its on-screen interface to enter invoices. After the model name changes to `claude-fable-5-2` on the Claude API, every request fails with a 400 error.

The bot still declares the earlier computer use tool. On Claude Fable 5.2 and Claude Mythos 5.2, a `tools` entry of type `computer_20251124` returns a 400 error on every platform except Amazon Bedrock.

The replacement is the `computer_toolset_20260801` toolset. Declare it in place of the old entry, drop the beta header, and send the entry with no `name` or display dimensions. Then update the agent loop for the toolset.

On Amazon Bedrock, both models accept the earlier tool. With the InvokeModel API there, send `computer-use-2025-11-24` in the `anthropic_beta` array of the request body.